A chess coaching app for iPad analyzes positions from a dozen different screens. Its developer wants Claude to work equally hard on every analysis and is tired of setting a reasoning hint at each call site, where one is easily forgotten.

The fix is the `fixedEffort:` argument of `ClaudeLanguageModel` in Claude for Foundation Models, the beta Swift package that offers Claude through Apple's Foundation Models framework on the OS 27 betas. It pins one Claude effort level for all requests made with that model object:

```swift
ClaudeLanguageModel(name: .opus5_5, auth: auth, fixedEffort: .xhigh)
```

This sets Claude Opus 5.5 to `xhigh`, with `auth` as the app's credential. The pinned value wins over the framework's per-request reasoning hints, so leftover hints at individual call sites don't override it. If no effort is sent at all, the Claude API falls back to the model's default level, and that default varies from model to model.